**Rewriting a "job is running" placeholder in the history**

A first result that reads like a progress notice has to go when an async tool fix calls for it. The call must end beforehand: wait until the final result arrives, or end the call yourself. Then overwrite that first result in `messages` with the output Claude should retain, without any wording about the call running. Leave other calls alone if the fix points to just one. In the Claude Messages API, these are the opening steps of turning async calls into ordinary calls.